**Q: A colleague uses both the regular Claude Desktop and our company's third-party setup on one machine. I assumed they're fully separate, so resetting the third-party one won't touch the regular one, right?**

That assumption is wrong for two folders. On a device that runs both Claude Desktop on third-party (3P) and standard Claude Desktop, `~/Claude/` and `~/.claude/` hold files for both modes. A full 3P reset deletes `~/Claude/`, and deleting it removes standard Claude Desktop's files in that folder as well. The same happens if you delete `~/.claude/`. Claude Desktop on 3P does keep its application data and logs in directories of its own, but these two home-directory folders are shared. Ask your colleague what the standard mode keeps in them before you delete either one.